Upgrading a plan mid-chat unlocks extra abilities in a project-management bot, which the code handles by adding entries to the list of tools. On Claude Fable 5.2 the next request gets a 400 error, and the automatic retry loop fails identically every time.

The request is failing the prefix check. On Claude Fable 5.2, each `thinking` block is valid only against the `system` prompt, `tools` and messages that came before it. If any of those changed, a request that sends the block back gets a 400 error, and retrying the same request body doesn't clear it. Freeze `tools` for the session and make the change with a mid-conversation system message, on platforms where those are available. This concerns code that builds the `messages` array itself. Nothing changes when Claude Code, claude.ai, Claude Managed Agents or the Claude Agent SDK manages the conversation history.